**Can disabling streaming avoid paying for a half-written refusal?**

It cannot. When a model on the Claude API writes some output, declines, and another model takes over, the output written before the decline is billed. A non-streaming response omits that text, so the application never displays it, but the omission has no effect on the charge. The rule comes from the pricing of server-side fallback, the beta feature that retries refused requests, under which any attempt that declined midway through its output is billed.